**Federation variables or the active profile: which wins in PHP and Ruby**

Suppose a host has workload identity federation variables set and also an active profile on disk. A Claude API client built without a credential argument picks the federation variables in both the PHP and Ruby SDK releases for API version `2026-10-21`. Older PHP versions chose the active profile here, while Ruby's order is unchanged. Three sources rank higher still: `ANTHROPIC_API_KEY` first, `ANTHROPIC_AUTH_TOKEN` second, and the profile that `ANTHROPIC_PROFILE` names third. PHP's `Anthropic\Client` and Ruby's `Anthropic::Client.new` use the first source that is set.